A request that removes a resource from a Managed Agents session can state an API version, beta values and a workspace in its headers. The version goes in `anthropic-version` as a string. Beta values go in `anthropic-beta`, typed as an array of AnthropicBeta. The workspace ID goes in `anthropic-workspace-id`, also a string. All three are optional headers of the Claude API's beta Delete Session Resource endpoint, `DELETE /v1/sessions/{session_id}/resources/{resource_id}`.